**Q: How can I tell from the logs that my scheduled reviewer's session has gone bad and needs a reset? I don't see any error lines.**

Track `recalled_findings`. In the Claude Cookbook's scheduled repository reviewer (Claude Agent SDK, Python), every resumed follow-up run prints a `RESUME-LINK` line that includes this count of prior findings the agent recalled. A steady count with `same_session=True` means continuity is working. When the count drops off, the session has degraded and it is time to reset by deleting `.last_review_session` so the next run reviews cold. The absence of errors is expected: a gradual collapse prints no marker, and `RESUME-LINK-BROKEN` appears only when the link breaks outright. Put a threshold on the count in your own alerting.